A confirmation banner in a fitness-coaching dashboard should read "Saved at level: high" after staff create an agent. It prints a garbled object instead. The developer had sent this `model` value to Claude Managed Agents in `POST /v1/agents`, then displayed the same field from the reply as text:

```json
{"id": "claude-opus-5-6", "effort": "high"}
```

The reply does not mirror the request. In Managed Agents, the response to an agent create or update echoes `effort`, the model's effort level, in object form. The string `"high"` comes back as:

```json
{"type": "high"}
```

The banner should therefore read the `type` key inside `effort`. The response also fills in any omitted `model` fields with their defaults, so the returned `model` object can contain values that the request never set. Code that displays or parses it should allow for those extra values.